`stop_reason` deserves a check at the end of every Claude API stream that uses server-side fallback, the beta feature (header `server-side-fallback-2026-07-01`) that retries a refused request on another model. A value of `refusal` means that no model answered, so the app should discard the text that streamed. The Python SDK exposes the value on the `message_delta` event:

```python
for event in stream:
    if event.type == "message_delta":
        if event.delta.stop_reason == "refusal":
            print("No model answered; discard the streamed text.")
```